`uri`, in a skill entry of the MCP Skills Extension (SEP-2640, Final, created 2026-04-23), is the full resource URI of the skill's `SKILL.md`, and a host reads it with `resources/read`. Supporting files are sibling resources under the same skill path, so `skill://pdf-processing/SKILL.md` sits beside `skill://pdf-processing/scripts/extract.py`. Retrieval always happens through these individually addressable resources. The extension defines no packed or bundled form of a skill.